A language-learning startup runs a tutor, a grader and a flashcard generator, each with its own Claude API key. The bill jumped, and the lead developer is combing through application logs to learn which service is responsible and which old keys sit idle.

The Claude Developer Console answers both questions, thanks to changes from December 4, 2024. On the Usage and Cost pages, data can be grouped by API key, which separates the three services because each uses a distinct key. On the API keys page, the **Last used at** column shows when each key was last used, and the **Cost** column shows its cost. That page sorts by any column, so sorting by **Cost** surfaces the priciest key and sorting by **Last used at** surfaces dormant ones.